**Which remote MCP server addresses a directory plugin can use**

Three kinds of `url` value pass for a remote MCP server in a Claude plugin directory submission: an absolute address beginning `https://` or `wss://`, a reference of the form `${user_config.KEY}`, and the empty string `""` for a plugin with no fixed endpoint. The entry also takes a `type`, one of `http`, `sse`, or `ws`. An address with any other scheme is blocked as **MCP server URL is not https**. Entries that don't fit the MCP schema block too, and malformed JSON is reported as **.mcp.json can’t be parsed**.